Leaving a solution room to grow is the stated reason behind a design choice in one Claude marketplace plugin: each Automation Anywhere solution it produces is placed inside a Process, the structure that carries forms, approvals, decisions and AI agent steps. This claim comes from the listing for Automation Anywhere Code, and it applies to every solution the plugin builds.